One hour of cache lifetime can be requested when using prompt caching with the Claude Messages API. The starting point is the basic marker, `{"type": "ephemeral"}`, which sits on the last block of the prompt's stable prefix. A second key in that `cache_control` object sets the time to live to an hour, and that key is `ttl` with the value `"1h"`.

```json
"cache_control": {"type": "ephemeral", "ttl": "1h"}
```